**Our deploy template leaves `ANTHROPIC_API_KEY` as an empty string when it isn't needed. How does Java's `fromEnv()` treat that?**

It depends on the major version of the Anthropic Java SDK. In v2, `fromEnv()` took the empty string and used it as the key, and did likewise for an empty token. In v3 (API version `2026-10-21`), an empty key or token counts as unset, so with no credential on the builder the search continues to the next candidate, such as `ANTHROPIC_AUTH_TOKEN` or `ANTHROPIC_PROFILE`. The `anthropic.apiKey` and `anthropic.authToken` system properties count as part of the environment for `fromEnv()`, and an empty value in one of them is treated as unset too.